**The `citations` field on a document block (Claude API)**

`"citations": {"enabled": True}` is the field, shown here in Python, that turns on citations in the Claude API, so that Claude's answer includes quotes from a document and their locations. It goes on a document block. A message to Claude is a list of blocks: a text block carries plain text such as the user's question, and a document block carries material such as a PDF or plain text.

```python
{
    "type": "document",
    "source": {"type": "text", "media_type": "text/plain", "data": returns_policy},
    "title": "Returns policy",
    "citations": {"enabled": True},
}
```

Every document block in the request needs the field.